Kwame copied compiler settings from an older project into his new one, a plant-watering schedule that renders inside an AI host. The copied settings only look at the `src/` folder, so the server file in the project root is left out.

An MCP App, an interactive UI built on the Model Context Protocol, typically keeps `server.ts` in the root and UI code in `src/`. The `tsconfig.json` for a manual TypeScript setup reaches both:

```json
{
  "compilerOptions": {
    "target": "ES2022",
    "module": "ESNext",
    "moduleResolution": "bundler",
    "strict": true,
    "esModuleInterop": true,
    "skipLibCheck": true,
    "outDir": "dist"
  },
  "include": ["*.ts", "src/**/*.ts"]
}
```

In `include`, `*.ts` picks up the server code in the root and `src/**/*.ts` picks up the UI code. The target is modern JavaScript, `ES2022`. ESNext modules with bundler resolution work well with Vite. `strict`, `esModuleInterop` and `skipLibCheck` are all true, and `outDir` is `dist`.